Tom has a finished plan for a Zoom recording bot and wonders where to turn now that it's time to configure sign-in and write code. While reading the skill files, he also wants to check which tools are connected.

The plan-zoom-integration skill, from the partner-built Zoom plugin for Claude in Anthropic's knowledge-work-plugins repository, lists four related skills:

- start, which routes a Zoom app idea to the right product and build path
- setup-zoom-oauth, for choosing the auth model, scopes, and redirect flow
- build-zoom-meeting-app, for an embedded or managed Zoom meeting flow
- build-zoom-bot, for bots, recorders, and real-time meeting processors

For Tom, setup-zoom-oauth and build-zoom-bot match the work ahead. His other question is covered by a note at the top of the skill, which points to CONNECTORS.md for unfamiliar placeholders or for checking which tools are connected.